**I want the code execution tool's REPL state to persist. Is there a version for that, and which Claude models run it?**

Yes: `code_execution_20260120` added REPL state persistence, and it was also the minimum version for programmatic tool calling. On June 18, 2026, the Python, TypeScript, Go, Java, Ruby, PHP, and C# SDKs gained support for it. Adopting it took no beta header; you set this field in the tool's definition:

```
"type": "code_execution_20260120"
```

The version was available on Claude Fable 5, Claude Mythos 5, Claude Opus 4.5 and newer, and Claude Sonnet 4.5 and newer.